**How do I tell the Claude API what shape of JSON I want, and where in the response does it show up?**

Use JSON outputs, one of the two structured outputs features. You describe the structure either as a JSON schema or as a type in your programming language, such as a Pydantic model in Python or a Zod schema in TypeScript, and send it with the request.

Claude returns JSON that follows the schema in the response's text content block. For a schema with name, email, plan interest and demo fields, that block holds something like this:

```json
{
  "name": "John Smith",
  "email": "john@example.com",
  "plan_interest": "Enterprise",
  "demo_requested": true
}
```